A podcast platform stores a size for each episode transcript, measured months ago on `claude-opus-4-6`. After moving to `claude-opus-4-7`, the developer finds that the same transcripts use noticeably more input tokens than the stored numbers predicted.

The tokenizer, which splits text into tokens, has changed. Claude 4.7 and later models, along with Claude Mythos Preview, use a newer one that produces approximately 30 percent more tokens for the same text than earlier models do. The exact increase depends on the content and workload shape, so multiplying the old figures by a fixed factor is only a rough guide. The transcripts should be recounted with Claude's token counting endpoint against the model that will be used. In Python:

```python
import anthropic

client = anthropic.Anthropic()
transcript = "Welcome to the show..."

response = client.messages.count_tokens(
    model="claude-opus-4-7",
    messages=[{"role": "user", "content": transcript}],
)
print(response.json())
```